# How to Save and Replay Zoom Webhooks During Development

A webhook is an HTTP request that Zoom sends to your server when an event such as `meeting.started` occurs. The testing and development guide in the Zoom plugin, a partner-built Claude plugin in Anthropic's knowledge-work-plugins repository on GitHub, recommends building a simple replay tool for these requests. Each incoming payload is written to disk, and later the file is read back and handed to your webhook-processing code so that you can test it again.

**Step 1: Capture every payload.** In the guide's Node.js example, the POST route at `/webhook` writes the request body to a file before it continues with normal handling:

```javascript
const fs = require('fs');

// Save incoming webhooks to file
app.post('/webhook', (req, res) => {
  const filename = `webhooks/${Date.now()}_${req.body.event}.json`;
  fs.writeFileSync(filename, JSON.stringify(req.body, null, 2));
  
  // Process normally...
});
```

The filename joins a timestamp from `Date.now()` to the event name in `req.body.event`, and the file goes in the `webhooks/` folder. The arguments `null, 2` make the saved JSON indented.

**Step 2: Replay a capture.** A second function takes the name of a saved file:

```javascript
// Replay saved webhook
async function replayWebhook(filename) {
  const payload = JSON.parse(fs.readFileSync(filename));
  await processWebhook(payload);
}
```

`replayWebhook` reads the file with `fs.readFileSync`, turns it back into an object with `JSON.parse`, and awaits `processWebhook(payload)`. The example does not define `processWebhook`; it stands for the code in your application that handles events.

**Step 3: Repeat after a change.** When you edit the handler, choose the file for the event you want by the event name in its filename, and pass it to `replayWebhook` again.